**When the collector listens on a port like 4318**

Suppose an organization's OpenTelemetry collector listens on port 4318 and should receive monitoring events from Cowork cloud sessions. Writing `:4318` into the URL risks those events never reaching it. The fix is a load balancer or reverse proxy placed ahead of the collector and listening on port 443. Its URL then goes in the **OTLP endpoint** field in **Organization settings > Data and privacy**, where Team and Enterprise organizations configure Cowork monitoring.